**Q: Our transcript table has a unique key on event ID, and inserts from the Claude Managed Agents stream occasionally collide on a `user.message`. Are IDs being reused for different messages?**

They aren't. You are seeing one event at two points in its life. A `user.message` that has to wait behind earlier events appears on the session stream with `processed_at: null`, meaning that it is queued. When the agent has processed it, the same event appears again, this time with an ISO 8601 timestamp in `processed_at`.

Handle the second sighting as a state change on the row you already have: keep the message, and record the timestamp. Inserting a second row would show the user's message twice.